When the message box in Claude stops offering a choice between "Chat" and "Cowork," the account has moved to a version that merges the two. Pro, Max, and Ultra plans are receiving this version through a rollout. Team and Enterprise plans have it only where **Chat and Cowork unified** has been switched on. This combined version is called the new Claude experience, and instructions written for Claude Cowork may not match it step for step.